**`NUDGE_TURN`: a constant you define**

`NUDGE_TURN` belongs to your application code in Anthropic's Python nudge example for the advisor tool (beta), the Messages API tool that lets an executor model consult a stronger advisor model. It identifies the assistant turn ahead of which a reminder to call the advisor is inserted, provided no advisor call has occurred so far.

```python
NUDGE_TURN = 2  # inject before this assistant turn if no advisor call yet
```

The default of 2 usually places the reminder at a point where the executor understands the task but has not yet settled on an approach.